**Can I validate skill IDs with a fixed-length regex before calling the Claude API's delete-version endpoint?**

That check would be fragile. In the beta Delete Skill Version endpoint, `DELETE /v1/skills/{skill_id}/versions/{version}`, the `skill_id` path parameter is a string that uniquely identifies the skill, and Anthropic warns that the format and length of these IDs may change over time. A pattern that matches every ID you have today could reject valid IDs later, and a database column sized to today's length could turn out too short. Store the skill ID as a plain string and pass it into the URL path unchanged.